**Non-Claude turns under preserved thinking**

Turns written by a non-Claude model can join a Claude API conversation without invalidating the Claude `thinking` blocks already in it. Two conditions apply. The turns are appended after the existing history as ordinary assistant messages, holding `text` and `tool_use` content and no `thinking` blocks. Everything earlier also remains as it was. Thinking that Claude Fable 5.1 produces after such a turn stays valid too, so the preserved-thinking prefix check, which looks for changed earlier content, is not tripped by the outside turn.